**Test plan for a Python parser of cited "field: value" replies from the Claude API**

The function below reads the `content` list of a Messages API response, as plain dictionaries. The request sent `claude-opus-5-6` a plain text document with citations enabled (pointers from the reply to document passages) and asked for one `field: value` line per field.

```python
def parse(content, fields):
    lines = [{"text": "", "citations": []}]
    for block in content:
        if block["type"] != "text":
            continue
        for i, part in enumerate(block["text"].split("\n")):
            if i > 0:
                lines.append({"text": "", "citations": []})
            lines[-1]["text"] += part
            if part:
                lines[-1]["citations"].extend(block.get("citations") or [])
    result = {}
    for line in lines:
        if ":" not in line["text"]:
            continue
        name, value = line["text"].split(":", 1)
        if name.strip() in fields:
            result[name.strip()] = (value.strip(), line["citations"])
    return result
```

Cases to cover:

1. **Value-only block.** The blocks `grass_color: ` and `green` join into one line. The citation on `green` has `"type": "char_location"`, `cited_text` "The grass is green. ", `document_index` 0, `document_title` "My Document", `start_char_index` 0 and `end_char_index` 20.
2. **Newline inside a block.** The text `\nsky_color: ` opens a second line, and `blue` brings a citation of "The sky is blue." from 20 to 36.
3. **Whole-line block.** A cited block can contain an entire line, and its citations attach to that line.
4. **Block spanning lines.** Every line holding part of the block's text receives its citations.
5. **Colon in a value.** Only the first colon splits the line, and both parts are trimmed.
6. **Closing note.** Lines with no colon, or with an unrequested name, are dropped.
7. **Gaps.** A field may be absent, empty or uncited, since the API guarantees neither a value nor a citation. The caller must detect each situation.